Among the plugins that the Claude marketplace on claude.com marks "Anthropic verified" is one named Bria AI. A visitor checking whether this plugin holds that mark can open its marketplace page, claude.com/marketplace/plugins/bria-ai, where the words "Anthropic verified" appear under the title Bria AI, along with a "View source" link for the plugin's source.